**Q: Self-hosted Claude Managed Agents, `async_tools` on. Where do I find the id for `user.tool_result` when the session never seems to go idle?**

Take it from the `agent.tool_use` event. The `tool_use_id` of a `user.tool_result` event, a string of 1 to 128 characters, is the id of the matching `agent.tool_use` event. The last `session.status_idle` event lists that id in `stop_reason.event_ids`, but a session with `async_tools` enabled may never enter the idle state, so watch for `agent.tool_use` events and not session status.

Run a call only if its `evaluated_permission` is `allow` or a `user.tool_confirmation` has allowed it. Then send the result through the Claude API's beta endpoint `POST /v1/sessions/{session_id}/events`. This event type is valid only on `self_hosted` environments.